`getFilterValue(selectId)` is a small helper in the build-dashboard skill, from the data plugin in Anthropic's anthropics/knowledge-work-plugins repository. It reads the current value of the dropdown with the given id and hands it back, except that the value `'all'` becomes `null`. Since the skill's combined filter logic only tests a filter that holds a value, choosing "All" applies no filter.

```javascript
function getFilterValue(selectId) {
    const val = document.getElementById(selectId).value;
    return val === 'all' ? null : val;
}
```